**Inline card constraints for MCP Apps**

The inline card, a compact MCP App component embedded in a Claude conversation, has these constraints:

- Height auto-fits to content, with no nested scrolling
- At most 2 actions, placed at the bottom of the card
- At most 4-5 data points
- No drill-ins, breadcrumbs, or multiple views
- No menus or popovers, only visible controls